Two administrators at a design agency share the upkeep of user profiles. Kenji returns from a week away and hears that a profile's data controls, the ones managed by Google, were changed, but neither he nor his colleague recalls which profile it was.

The Compliance API keeps an activity type for this event. `platform_user_profile_google_managed_data_controls_updated` records that the Google-managed data controls of a user profile were updated, and Kenji can filter the feed down to it:

```http
GET /v1/compliance/activities?activity_types[]=platform_user_profile_google_managed_data_controls_updated
```

Each result carries `user_profile_id`, the tagged ID of the affected profile, which answers his question. It also has an `actor`, and it can include an `updates` array of objects. That array is optional, so any script Kenji writes should cope with activities that arrive without it.